**One of our customers failed the ZDR eligibility check. What retention do their Claude requests get now?**

On the models that the check covers, they get standard data retention. When a platform offers zero data retention (ZDR) to its end customers, meaning the customers it serves through its own product, Anthropic requires standard retention for every end customer who isn't eligible. You can't leave that customer on ZDR for those models.

The scope matters here. The end-customer eligibility check applies only to certain models and isn't a blanket rule across the whole lineup. Confirm which of the models that this customer uses are covered, then apply standard data retention to their traffic on those models.